**One feature, many tools, one Claude Code session**

A developer asks Claude Code, "Add the feature described in JIRA issue ENG-4521 and create a PR on GitHub." Later requests have Claude analyze the feature's usage in Sentry and Statsig, pull emails of 10 random users of it from PostgreSQL, and prepare Gmail drafts inviting them to give feedback. Another request revises the standard email template using Figma designs shared in Slack. All of these depend on having the relevant Model Context Protocol (MCP) servers connected.